Part 2 of Anthropic's Ship Your First Managed Agent workshop is the multiagent part. Claude Code adds a second agent, the investigator, and puts it on the roster of the incident commander. In a new session the participant says, "Three pages are open. Run the incident." The commander opens one thread for each on-call page, and when the investigators report back it compares their root causes.